Someone who runs the same lengthy funding search in Claude has two awkward options. Locating the prompt and pasting it in has to be repeated on every use. Placing it in the instructions in Settings attaches it to all chats, whether or not a given chat needs it. The better home for such a prompt is a folder of written instructions that Claude opens only when the job requires it, which is known as a skill.